**Q: I'm new to the Claude Code extension for VS Code. A coworker told me to "flip useTerminal," but I'm not sure where that lives or what it's really called.**

It lives in VS Code's own settings, and its full name is `claudeCode.useTerminal`. Every setting of the Claude Code VS Code extension carries the prefix `claudeCode.`, so a short name such as `focusView` corresponds to `claudeCode.focusView`.

To change one, open the settings with `Cmd+,` on Mac or `Ctrl+,` on Windows and Linux, then search for the full name. Searching for "Claude Code" brings up the extension's settings in general. The setting your coworker named, `claudeCode.useTerminal`, launches Claude in terminal mode instead of the chat panel.